We have zero data retention set up on our Claude Platform organization. If we turn on linked billing for a partner's product, does that setting carry over?

It doesn't. With linked billing, the beta feature in which Anthropic bills your Claude Platform organization for Claude usage in a partner's product, the requests run in the partner's organization. Your own data retention settings, zero data retention included, therefore don't apply to that usage, even though the bill comes to you. Anthropic also gives a direct warning: don't link if you need HIPAA, FERPA, or customer-managed encryption key (CMEK) coverage for this usage.